**Where in my EFS bucket do the Safety Case files land? I expected `review-cases/` at the root.**

They sit one level down. In a customer-owned storage bucket for Enterprise Frontier Safeguards (EFS, in beta), Safety Case files go in a folder named after your Anthropic organization ID. Two example paths:

```
<organization ID>/review-cases/<id>.json
<organization ID>/review-responses/<case_id>.json
```

Customer-owned storage is a bucket in your own cloud account, and Safety Cases are the items that your team reviews under EFS. Any script that looks for cases or writes responses should therefore start its paths with the Anthropic organization ID, then the subfolder name.